The cease-and-desist skeleton in the `/demand-draft` skill, from the litigation-legal plugin of Anthropic's claude-for-legal repository, begins with the parties and the right being asserted, whether trademark, copyright, contract or common law. It then lists the specific infringing acts with dates and evidence. The demand asks the recipient to cease immediately, remove, account for past use and confirm compliance in writing. After a compliance deadline come the consequences of non-compliance: litigation, injunctive relief, statutory damages if applicable, and fees. A preservation demand covering documents, metadata and systems related to the alleged conduct precedes the signature block. The skeleton applies only when no seed doc serves as template.